**Testing an Activity Feed cursor from the shell**

*Before I write any code, I'd like to try a saved cursor by hand against the Claude Compliance API. What headers and parameters does the request need?*

Send a GET request with your key, the version header, a page size, and the cursor:

```bash
curl --fail-with-body -sS -G \
  "https://api.anthropic.com/v1/compliance/activities" \
  -H "x-api-key: $ANTHROPIC_COMPLIANCE_ACCESS_KEY" \
  -H "anthropic-version: 2026-10-21" \
  --data-urlencode "limit=5000" \
  --data-urlencode "before_id=activity_01DeFgHjKmNpQrStUvWxYzAb"
```

Replace the `before_id` value with the `first_id` that a previous Activity Feed response gave you. The request then returns activities newer than that cursor. The `limit` of 5,000 is the largest page size allowed. Your Compliance Access Key or Admin API key needs the `read:compliance_activities` scope.